Owen, a data engineer at an energy company, mirrors his organization's Claude settings into a reporting database. His loader uses the `id` of every API object as the primary key, and it fails on the records that say which workspace is listed for which trace collector.

Those records are `BetaTelemetryDestinationWorkspace` objects, returned by the Claude API's beta endpoint Add a Telemetry Destination Workspace. Each one is an entry on the workspace list of a telemetry destination, the target that receives spans. The entry has no `id` field. It is identified by `telemetry_destination_id` and `workspace_id` taken together:

```json
{
  "created_at": "2019-12-27T18:11:19.117Z",
  "telemetry_destination_id": "telemetry_destination_id",
  "type": "telemetry_destination_workspace",
  "workspace_id": "workspace_id"
}
```

Owen gives the table a composite primary key made of those two columns.